Clearing an organization's default Claude Code managed settings through the Claude API is done with `null`, using a POST request rather than a DELETE request. Setting the defaults or replacing them goes through that same POST call on the `rbac_group_default` resource:

```
POST /v1/organizations/claude_code/managed_settings/rbac_group_default
```

All three actions belong to the beta endpoint Update RBAC Group Default Claude Code Managed Settings.